A caterer asks how much he keeps from each sale after ingredients. His books suggest that he keeps all of it, which he knows is wrong because he pays for food every week.

The QuickBooks report traps file in Anthropic's Small Business plugin notes how this happens. COGS, the cost of goods sold, may be empty even when costs exist. Costs booked to an operating expense account never reach `totalCogs`, so gross margin reads 100% while the business plainly has costs. If the caterer's ingredient purchases were recorded as operating expenses, his margin figure would look perfect for that reason alone.

The instruction to skills is conditional: when `totalCogs` is 0 and expenses are not, they say that the books have no cost-of-goods split. They do not report a 100% margin to him.